doc-extract, the text-extraction skill in the Claude for Healthcare plugin, sets a verification rule for multi-column tables, whose columns can interleave in extracted text. If an answer comes from one column of such a table and the document has no redundant restatement of the value elsewhere, the original page should be read directly before the value is treated as ground truth. The `=== [page N] ===` anchor gives the page number, which goes to the Read tool's `pages` parameter (for example pages: "37") to render only that page to vision.